`inferenceModelPricing`, a setting for third-party (3P) deployments of Claude Desktop, gained rates for 1-hour cache writes and for long prompts in v20.24353.0 (2027-01-05). The same release raised two ceilings: `inferenceModelPricingMultiplier` could from then on be up to 10, and `usageTags`, which is in beta, could hold up to 64 tags. Before setting a multiplier above 1 or more than 16 tags, an administrator must update all devices, because older versions can then block WSL sessions.